**New to preserved thinking here. I fixed a typo in one tool's description halfway through a Claude Fable 5.1 conversation. The schema is identical, so is that harmless?**

Unfortunately it counts as an edit. The Claude API's prefix check, which confirms that nothing ahead of a replayed `thinking` block has changed, compares each tool as a full definition: its name, its description and its `input_schema`. The description is part of that comparison just as the schema is. Altering the wording of a single tool, even by a typo fix, invalidates every thinking block produced before the change. Keep each tool's text frozen for as long as the conversation lasts.